"Send us a message" is the option that initiates the support process for Claude for Government. A Claude for Government Desktop Org Admin or Tenant Admin reaches it by first clicking "Support" in the admin portal, which opens a help center article that has a messenger icon in its lower right corner. Other roles cannot use this prioritized path. Sensitive information should not be shared with Anthropic's AI support bot.